Lena freelances as a sysadmin for a design studio. The studio's build machine accepts only old SSH encryption, and staff reach it through shell commands that Claude runs in Cowork tasks. Starting January 4, 2027, those commands might not connect to servers that support only finite field Diffie-Hellman key exchange or DSA keys, so Lena edits the SSH server's settings. Her usual routine is to save the file, restart the service and see what happens.

That routine carries a risk here. An SSH server won't start with settings that it doesn't support, so a restart could leave the machine with no SSH service running. Before she restarts the server, Lena runs this command on it:

```bash
sshd -t
```

Only after that check does she restart the SSH server and try the connection from a Cowork task again.